Adaeze freelances on web shops. After each change she clicks through checkout herself, takes screenshots, and then opens GitHub. She wants a Claude Code helper that has both browser control and her existing GitHub connection, with the browser tools kept to that helper alone.

One subagent file can combine the two kinds of `mcpServers` entry, an inline MCP server and a reference by name:

```yaml
---
name: browser-tester
description: Tests features in a real browser using Playwright
mcpServers:
  - playwright:
      type: stdio
      command: npx
      args: ["-y", "@playwright/mcp@latest"]
  - github
---

Use the Playwright tools to navigate, screenshot, and interact with pages.
```

The `playwright` entry is an inline definition scoped to this subagent only. The bare `github` entry reuses a server she has already configured. When the file sits in a project's `.claude/agents/` directory, the inline server needs that folder to be trusted first.